**House rules for our internal Claude wrapper: validating extended thinking requests**

Our wrapper library still forwards extended thinking requests to earlier models such as Claude Opus 4.5 and Claude Haiku 4.5 on the Messages API. Extended thinking is the deprecated mode in which `thinking` has type `"enabled"` and a `budget_tokens` number. The wrapper applies five rules before a request leaves the process.

1. **Reject an out-of-range budget.** `budget_tokens` must be 1,024 or higher and strictly less than `max_tokens`, which reserves room for the answer. Error messages should remind callers that the budget is a target Claude may undershoot by a wide margin, and that `max_tokens` alone is a hard limit.

2. **Reject a budget when `max_tokens` is 0.** That value is how cache pre-warming works, and a request of that kind can't include a budget. The two features are incompatible.

3. **Reject forced tool calls.** The API answers with an error when a tool call is forced under extended thinking, so failing locally saves a round trip. Callers who want thinking between tool calls must be told that it requires a beta.

4. **Send budgets over 32,000 tokens to batch processing.** Long requests of that size can time out otherwise.

5. **Warn when a conversation changes its budget.** A different `budget_tokens` from one request to the next causes cached messages to miss. The wrapper stores the first budget with the conversation and flags any later value.

Rules 1 and 2 reduce to a short Python check:

```python
def budget_is_valid(budget_tokens, max_tokens):
    return 1024 <= budget_tokens < max_tokens
```